# Troubleshooting: an MCP Inspector load run ended unexpectedly

These entries cover `tools/call --load` runs of the MCP Inspector against a Model Context Protocol server.

**The run exited `5` with no traffic sent.** The tool wasn't found. The Inspector looks it up once, before the clock starts, so a wrong name produces exit `5` and not a 100% error rate. Check `--tool-name`.

**Many calls failed, yet the exit code was `0`.** This is expected. The summary is the result of a completed run, so it exits `0` at any error rate unless a threshold such as `--load-max-error-rate` is set.

**Every call failed, and `errorMessages` shows an OAuth challenge.** The tool needs scopes that the session lacks, and load runs never prompt for OAuth step-up. Run one plain `tools/call` of the tool to grant the scopes, then start the load run.

**The run was shorter than requested, with a warning on stderr.** Look for this in the summary:

```json
"stoppedEarly": { "reason": "consecutive_errors" }
```

The Inspector gives up once 50 calls in a row have thrown, or once calls have done nothing but throw for a full second. This keeps a server that died mid-run from filling the window with thousands of instant failures. Tool errors don't trigger the stop, because a tool error is the server answering. The summary covers what completed, and the stop leaves the exit code unchanged.

**The exit code was `130`.** The run received Ctrl+C or SIGTERM. The first signal stops new calls, lets in-flight calls finish and prints the summary with `stoppedEarly.reason` `interrupted`. The envelope `code` is also `interrupted`, and no threshold is checked. A second Ctrl+C exits `130` immediately.